**What happens to your voice in Claude**

Claude accepts speech in two ways: voice mode, which is a spoken conversation, and dictation, in which a person speaks a prompt. In both cases the default is that Anthropic doesn't keep the audio. The speech is converted to text, the recording is deleted, and the text is saved in the person's chat history. That text is covered by the same privacy settings as any other chat. Someone who has chosen not to share chats with Anthropic to improve Claude keeps that choice for text that began as speech.

A person who wants to help improve voice mode and dictation can choose to share recordings of voice conversations and dictated prompts with Anthropic. Sharing is off unless the person turns it on.

Anthropic uses shared recordings to evaluate and improve those two features. One example is checking how accurately Claude understands what the speaker says. Two uses are ruled out: Anthropic doesn't use the recordings to recreate a person's voice, and it doesn't use them to recognize who someone is from their voice.

Availability depends on both plan and platform. Free, Pro, Max, and Ultra plans can share recordings from voice mode and dictation. Team and Enterprise plans can't, and neither can organizations with zero data retention (ZDR). On the platform side, sharing currently exists only in Claude for iOS and Android. The setting doesn't appear on the web or in Claude Desktop, and Anthropic doesn't keep voice mode or dictation recordings made there.